**Where does the `file_id` in a `user.define_outcome` rubric come from? I only have my criteria as a Python string.**

It comes from a Files API upload. Write the markdown to disk, upload it with the Python SDK, and read `id` from the returned object:

```python
from pathlib import Path
from anthropic import Anthropic

client = Anthropic()

RUBRIC = """# DCF Model Rubric

## Output Quality
- All figures are in a single .xlsx file with clearly labeled sheets
"""
Path("/tmp/rubric.md").write_text(RUBRIC)

rubric = client.files.upload(file=Path("/tmp/rubric.md"))
print(rubric.id)
```

Then set `"rubric": {"type": "file", "file_id": rubric.id}` on the `user.define_outcome` event, which tells a Claude Managed Agents session what result to work toward. The uploaded rubric can be reused across sessions. Managed Agents is in beta under the header `managed-agents-2026-04-01`.